**Do all the "rai" and "at" tools in the MSCI Connector start with `get_`?**

Not quite: six of the seven do, and one does not. In the MSCI Connector for Claude, the four tools with `rai` in their names all begin with `get_`: `get_rai_catalog`, `get_rai_metadata`, `get_rai_results` and `get_rai_reference_docs`. Of the three tools with `at` in their names, two follow the same pattern, `get_at_server_info` and `get_at_server_auth`. The exception is `read_at_instruction_guidance`, which begins with `read_`. These seven are among the 24 tools named on the connector's listing in the Claude marketplace.